**I can't find an `attach` method on `external_storage` in the Python SDK. How does an EFS bucket get linked to a workspace?**

Look at the workspace instead of the storage. For Enterprise Frontier Safeguards (EFS, in beta), attaching a customer-owned S3 bucket is an Admin API workspace update, `POST /v1/organizations/workspaces/{workspace_id}`:

```python
client = anthropic.Anthropic()

workspace = client.beta.organization.workspaces.update(
    "wrkspc_01JwQvzr7rXLA5AGx3HKfFUJ",
    inference_data_privacy={
        "safeguards_storage": {
            "type": "external",
            "external_storage_id": "estrg_01SDCCSbTxrXDpWc1phhtcfK",
        },
        "human_review": {"type": "disabled"},
    },
    betas=["efs-2026-10-01"],
)
```

Substitute your own workspace ID and your activated bucket's ID. The saved type is at `workspace.inference_data_privacy.safeguards_storage.type`, but that value doesn't prove the attach has taken effect, since the change isn't immediate. Check first that your key or token belongs to the right organization, because the first successful attach ties the bucket to it. Treat that tie as permanent.